**`BasicConstraints`, `KeyUsage` and `SubjectKeyIdentifier` on an MCP tunnel CA**

Three extensions are required on a self-issued CA (certificate authority) certificate for MCP tunnels on Claude Platform (research preview):

- `BasicConstraints` is present with `CA:TRUE` and marked critical.
- `KeyUsage` includes `keyCertSign`.
- `SubjectKeyIdentifier` is present.

The last one has a counterpart: the proxy's server certificate must carry an `AuthorityKeyIdentifier` extension that matches it. Certificates generated by the setup component already comply.